Code that writes unset options as JSON nulls will break session creation in Claude Managed Agents (beta). This fragment earns a 400:

```json
"async_tools": null
```

A developer who wants a session with no async tools should drop the key entirely or send the object `{"type": "disabled"}` as its value. Either way, the created session comes back showing `{"type": "disabled"}`.